Unified Claude, Anthropic's single experience for chat and Cowork, is available to Claude Enterprise organizations on three surfaces: web, desktop, and mobile. Anthropic named all three in the Claude changelog entry that announced general availability, which followed a public beta. The account type listed for the release is Enterprise.